# Design note: where credentials live in the Claude Office add-in

The Claude add-in for Excel, PowerPoint, Word and Outlook runs in a sandboxed iframe inside the Microsoft application. Claude Code can use the operating system keychain, and the add-in cannot.

**LLM gateway.** The credentials that a user enters are held locally in the browser's localStorage within the iframe and are not synced to Anthropic's servers. The rule that follows is that users enter gateway-issued tokens only, never raw cloud-provider credentials.

**Keyless Foundry direct.** This option replaces the shared Microsoft Foundry resource key with each user's own Microsoft Entra ID token. No key is embedded in the manifest, and none is stored on the device of a user who connects this way. The add-in obtains the token inside Office through Nested App Authentication and presents it to `<resource>.services.ai.azure.com` in an `Authorization: Bearer` header. It renews the token silently before expiry and re-authenticates once if Azure rejects a token early. Where silent sign-in isn't available, the user sees a Microsoft prompt, and a first sign-in then connects automatically.

Keyless sign-in has two limits.

- *Earlier connections persist.* For a user who connected with the API key before the admin switched to keyless, the add-in continues to send the stored key until that user logs out.
- *The required role is broad.* Users or groups need Cognitive Services User on the Foundry resource. The add-in uses it only to send requests to Claude deployments, yet it also lets holders list the resource's API keys, which give full access to the resource, and use every other data action, such as reading agent threads, messages or connection credentials. Admins should review the role before assigning it.